**Q: Am I right that the Claude for Manufacturing breakdown skill uses one fixed layout for every cause, even the most likely one?**

You are. The breakdown-diagnosis skill in Anthropic's Claude for Manufacturing plugin writes every candidate cause, including the leading one, under the same three sub-headings, in this order: Evidence / First check / Expected fix and repair path.

The purpose is to make gaps visible. A candidate whose expected fix is missing shows an empty heading, which a reader can see. The skill records the case behind the rule: a rerun found the leading candidate silently lacking an expected fix while candidate 2 had one. A fixed shape, the skill says, is what stops that.